**Design note: what the account-level IAM actions for EFS control**

Enterprise Frontier Safeguards (EFS, in beta) on Claude Platform on AWS needs a bucket that you own, which you connect to Anthropic as a storage destination. The destination and the S3 bucket are separate things, and the IAM actions reflect that.

A destination's life maps onto `aws-external-anthropic` actions. You connect it with `RegisterAccountExternalStorage` and run **Test setup** with `ActivateAccountExternalStorage`. You inspect it with `GetAccountExternalStorage`, or see all of them with `ListAccountExternalStorages`. `UpdateAccountExternalStorage` changes its display name. `DeregisterAccountExternalStorage` deletes the destination and leaves your S3 bucket in place. Once a workspace uses the bucket, though, the bucket is tied to the organization and its storage destination can't be deleted.

Four more actions concern the organization:

| Action | What it allows |
| --- | --- |
| `GetAccountPrograms` | Seeing what Anthropic has approved for your organization |
| `GetAccountWorkspacePolicy` | Seeing the organization's policy for new workspaces |
| `UpdateAccountWorkspacePolicy` | Changing the policy for new workspaces |
| `UpdateComplianceSettings` | Changing the Compliance API setting |

The Compliance API setting matters during setup. Turning on EFS also turns on Access Transparency, which can't turn on while the Compliance API is off, and Anthropic refuses the save in that case.

The principal that you sign in with gets the storage setup permission from `AnthropicFullAccess`. In a policy of your own, allow all ten actions on `Resource: "*"`.